**S3 or Cloud Storage: who does the deleting?**

*We're comparing bucket options for Enterprise Frontier Safeguards on Claude Platform. I figured Anthropic clears out expired data either way. True?*

Only for one of them. In Enterprise Frontier Safeguards (EFS, in beta), the bucket type decides who deletes expired Sealed Safety Data, meaning prompts, responses, and model reasoning encrypted in Anthropic's format.

- **Amazon S3 on Claude Platform:** Anthropic deletes an object once everything in it is past the retention period, which is up to 28 days after the request. You set up no cleanup, but old versions and some objects stay longer.
- **Google Cloud Storage:** The bucket's own lifecycle rules do the work. They delete each object after it is 28 days old and permanently remove it at least a day later.